**Is there a size cutoff for attachments in the claude-api skill's eval report? Some of my test PDFs are big scans.**

There is, at roughly 2 MB. When the full eval report viewer (`build-report.mjs`) builds `report.html`, attachment files under about 2 MB are inlined into the page. Larger ones stay as download links. A 600 KB screenshot would therefore be embedded, while a 9 MB scanned PDF would show up as a link to download. The cutoff applies to the full viewer only. The lite builder (`build-report-lite.mjs`) doesn't render attachments of any size; it links the trace file, and you open the referenced paths directly.